# Threat Guide: When MCP Tokens Reach the Wrong Party

Use this guide to match a token risk to the control that the Model Context Protocol (MCP) authorization specification, version 2026-07-28, assigns to it.

**Could someone read tokens from your client's storage, or from your server's cache or logs?**
Treat this as token theft. With such tokens, an attacker sends requests that resource servers see as legitimate and gains access to protected resources. Secure token storage is a MUST for both MCP clients and MCP servers, together with the OAuth best practices in OAuth 2.1 Section 7.1.

**Do you run the authorization server and want a leak to do less harm?**
Issue short-lived access tokens, which the specification recommends with a SHOULD. If you serve public clients, you MUST also rotate their refresh tokens as OAuth 2.1 Section 4.3.1 describes.

**Might your MCP server receive a token meant for something else?**
Validate the audience, meaning the party the token was intended for. An MCP server MUST confirm that each presented token was specifically issued for its use. Token passthrough is not an available design choice, because it is explicitly forbidden.

**Does your client interact with more than one authorization server?**
Plan for the mix-up attack described in RFC 9207 Section 1. Here the attacker controls one of those authorization servers and tries to make the client hand over an authorization code or token issued by another, honest one. The required mitigation is specified in the MCP specification under Authorization Response Validation.

| Threat | Who acts |
|---|---|
| Stolen stored, cached or logged tokens | MCP client and MCP server |
| Impact of a leak | Authorization server |
| Token for another audience | MCP server |